**Q: Worried about two things: if I slip a system message into the middle of a conversation, is it weaker than the main system prompt, and does it wreck my prompt cache?**

Neither happens. In the Claude Messages API, a mid-conversation system message has the same authority as the top-level `system` field, and adding one doesn't invalidate the prompt cache for the content that precedes it. It's available on supported models only. Place it right after a user turn:

```python
messages=[
    {"role": "user", "content": "Hello, Claude"},
    {"role": "assistant", "content": "Hello!"},
    {"role": "user", "content": "Can you describe LLMs to me?"},
    {"role": "system", "content": "Keep answers to three sentences from now on."},
]
```

When you send later requests in the same conversation, leave that message where it is.